**Scheduled deployments and idle limits once an agent is active**

Scheduled deployments resume starting sessions when their agent is unpaused on a self-hosted Claude Managed Agents server. Pause or archive the ones that shouldn't run before you send the unpause request. The idle limit is a second thing to check at that moment. A session that has passed it can lose `/workspace` soon after the unpause, so reset that session's idle time beforehand.